# Test cases for a computer use executor

An executor is the code in your application that performs the actions Claude requests through the Claude API's `computer_toolset_20260801` toolset. These cases target optional parameters and limits.

**Dragging**
- `left_click_drag` with `{"start_coordinate": [120, 90], "coordinate": [120, 480]}` presses at the first point, travels to the second, and releases. Repeat with `"text": "alt"` to cover modifiers.
- The sequence `mouse_move`, `left_mouse_down`, `mouse_move`, `mouse_move`, `left_mouse_up` produces a bent drag that `left_click_drag` can't express. Both button members take `{}` and act at the cursor.
- A lone `mouse_move` hovers and produces no click.

**Scrolling**
- All four `scroll_direction` values work: `"up"`, `"down"`, `"left"`, `"right"`.
- `"scroll_amount": 3` means three wheel clicks.
- Without `coordinate`, `scroll` acts at the current cursor position. With `"text": "ctrl"`, the modifier is held for the scroll.

**Keyboard**
- `type` with `{"text": "Return"}` enters six literal characters at the keyboard focus, while `key` with the same input presses the Return key.
- `key` parses `+`-joined combinations such as `"ctrl+s"` and `"alt+Tab"`.
- An omitted `repeat` gives one press, and the top value of 100 gives a hundred.

**Timing**
- `hold_key` keeps the key or combination in `text` down for `duration` seconds.
- `wait` pauses for `duration` seconds, as when an application is loading.
- Executor timeouts allow for the 300-second maximum on both.

**Members you don't support**
- Every member is enabled by default, so confirm that each has an implementation or is withheld through the toolset's `configs` parameter. Withhold `zoom` this way if the environment can't produce zoom images.
- A call to a withheld or unimplemented member gets a `tool_result` with `is_error: true`.